**Q: I noticed `doc-flow`, `doc-tree` and `doc-draft` in the html-plan runtime. I assume they're standard blocks I should use in most plans, the same as `doc-code` or `doc-schema`?**

No. They do ship in the runtime of the html-plan plugin (GitHub repository anthropics/claude-plugins-community), but they are fallbacks. The skill's blocks reference lists them under "Also in the runtime" with the instruction "Reach for these only when nothing above fits."

Try the main blocks first, such as `doc-mock`, `doc-calls`, `doc-schema`, `doc-code` and `doc-ask`. When none of them suits the point, `doc-flow` shows parts and how they connect, `doc-tree` shows which files exist, and `doc-draft` holds long text for the reader to edit.